**Q: What fields end up on the intake form when Claude reads an RFQ?**

The customer-inquiry-intake skill in the Claude for Manufacturing plugin builds the form per `shared/contracts/intake-form.md`, in exactly the shape that the `quote-build` skill consumes. For the inquiry as a whole it records customer and contact, the RFQ reference, dates received and due, and commercial terms as stated: payment, freight, packaging and liability. Each line holds part and description, revision, quantities with their breaks, material, finish, certifications and a per-line delivery date. It also holds key specs and tolerances, each with its reading basis (how it was read), estimated annual usage for a repeat part, and the line's geometry inputs and geometry path.